Fifteen documents can come out of a full scan of a Salesforce org run with the Cirra AI Salesforce Admin plugin, while a scoped scan reports more narrowly. The audit behind those results reaches across Apex, Flows, LWC, the data model, permissions and further domains, according to the plugin's listing in the Claude marketplace. The skill that carries out this org audit is sf-audit.